The technical director of an events company wants live text for Zoom panels. He is unsure whether the team has to bring in a separate vendor to turn speech into words or whether Zoom can supply the text itself.

Both routes appear in the AI Integration guide of the Zoom plugin, part of Anthropic's knowledge-work-plugins repository. Each runs on RTMS, which gives real-time access to meeting media.

Option 1 uses Zoom's built-in transcript, delivered through RTMS. The application listens with `rtmsClient.on('transcript', ...)` and receives text that is already transcribed.

Option 2 sends RTMS audio to an external speech-to-text (STT) service, and the guide names Whisper and Deepgram. Here the application listens with `rtmsClient.on('audio', ...)` and forwards each audio chunk to the service; the guide's worked example uses Deepgram. A separate vendor is therefore needed only for the second option.